Porting a compiled TypeScript Agent SDK app from macOS to Windows changes two parts of the import that embeds the Claude Code binary. The platform package must match the `--target` passed to `bun build --compile`, and the file name inside the package differs too. Where macOS on Apple Silicon uses `@anthropic-ai/claude-agent-sdk-darwin-arm64/claude`, Windows on x64 uses `@anthropic-ai/claude-agent-sdk-win32-x64/claude.exe`, since the subpath on Windows is `claude.exe`.